**Worked example: registering a dice tool for Claude with the MCP TypeScript SDK**

The goal is to let Claude roll dice through an MCP server written in plain JavaScript. In MCP, a tool is a function that a server offers to Claude. The SDK adds one with `registerTool`, which takes the tool's name, an object holding `title`, `description` and `inputSchema`, and a handler function.

```js
import { McpServer } from '@modelcontextprotocol/sdk/server/mcp.js';
import { z } from 'zod';

const server = new McpServer({ name: 'quickstart-server', version: '1.0.0' });

server.registerTool(
  'roll_dice',
  {
    title: 'Roll dice',
    description: 'Roll `count` dice with `sides` sides each. Returns each roll and the total.',
    inputSchema: {
      sides: z.number().int().min(2).max(100).describe('Number of sides per die (2-100)'),
      count: z.number().int().min(1).max(10).default(1).describe('How many dice to roll (1-10)'),
    },
  },
  async ({ sides, count }) => {
    const rolls = Array.from({ length: count }, () => 1 + Math.floor(Math.random() * sides));
    const total = rolls.reduce((a, b) => a + b, 0);
    return { content: [{ type: 'text', text: `Rolled ${count}d${sides}: [${rolls.join(', ')}] total=${total}` }] };
  },
);
```

Follow one call through it. Claude bases its decision to use `roll_dice` on the `description` string. The `inputSchema`, an object of `zod` fields, tells the client what to send: `sides` is a whole number between 2 and 100, while `count` ranges from 1 to 10, may be omitted, and then takes the value 1.

Suppose Claude calls the tool with `sides` set to 20 and `count` set to 3. The handler, the third argument, runs at that moment and produces three random rolls. If they come up 4, 17 and 9, the returned text block reads `Rolled 3d20: [4, 17, 9] total=30`. Claude reads whatever sits in `content` as the tool result, so the handler puts both the individual rolls and the sum there.